**I enabled compaction, but nothing has been summarized yet**

*My chat is at roughly 90,000 input tokens with the `compact_20260112` edit on and no trigger set. Still no summary. When does it kick in?*

You haven't reached the default. Threshold compaction on the Messages API (beta, header `compact-2026-01-12`) begins only when input tokens hit the trigger, and with no trigger specified that is 150,000 tokens. To compact sooner, give the edit its own value, which has to be 50,000 or more. In the Python SDK, this argument to `client.beta.messages.create` moves the trigger to 80,000:

```python
context_management={
    "edits": [
        {
            "type": "compact_20260112",
            "trigger": {"type": "input_tokens", "value": 80000},
        }
    ]
}
```